Ingrid's repository has long instruction files full of coding conventions. Her agent hands translation of interface strings to a helper agent, which has no use for those conventions, and she has been moving the files aside before each run.

In the TypeScript Claude Agent SDK, that helper is a subagent described by an `AgentDefinition` in the `agents` option, and the instruction files are CLAUDE.md files. Version 0.3.271 added the optional `omitClaudeMd` field to `AgentDefinition`, so a subagent can run without the user, project and local CLAUDE.md files. Managed policy files still load, so the field does not remove those.

One more change in version 0.3.271 can affect her upgrade: it removed `persistent` from the `MonitorInput` tool type, so code that refers to that field needs updating.